**My app never used thinking. What changes on Claude Sonnet 5.6?**

An application that never asked for thinking gets it anyway on Claude Sonnet 5.6, because thinking is always on for that model. Three adjustments apply to Messages API code from any earlier Sonnet or Haiku starting model. First, give such requests a higher output limit and run them with adaptive thinking at `low` effort. Second, make the response parser deal with thinking blocks. Third, if users see the model's thinking text, or what it writes between tool calls, configure the thinking display.